**Why the order of steps matters in a self-hosted Claude Managed Agents upgrade**

Several security fixes in this upgrade work only when they happen in a certain sequence.

*Close the leak, then issue the new key.* Agents can read the server API key if your own worker holds it in an environment variable. Take it out of the worker first, and only then replace the server API key and your environment keys. Workers that use the `srt` sandboxing script follow the same pattern: sandbox code could read the environment key, so set up the script and its policy again from the new archive's documentation before you replace that key.

*Upgrade every egress gateway, then replace credentials.* Sandbox code could read `environment_variable` credentials whose value contains `%25` or ends in `%2`. Replacing them before all gateways are upgraded would expose the replacements too.

*Back up, stop, then delete the signing key.* If you rotated the encryption key over a possible leak, someone holding the earlier key and an old backup can still sign workers' tokens. Right after the database backup, confirm that all servers have stopped and delete the signing key. The new release generates another at startup. On Docker Compose, work from the old Compose directory (the service is `cma-onprem` on 0.15.0 or earlier):

```bash
docker compose stop cma-server
echo "DELETE FROM store_config WHERE key = 'worker_token_key';" \
  | docker compose exec -T postgres sh -c 'psql -U "$POSTGRES_USER" -d "$POSTGRES_DB"'
```

After a completed upgrade, stop running work first, do both steps in the running stack's directory, and start the new release again.

*Rule out a rollback, then require `nbf`.* When you come from 0.17.0 or earlier, agent tokens gain `nbf`, set 15 seconds before `iat`. The old release omits it, so verifiers shouldn't demand it yet. Lifetime limits are measured from `iat`.